# Briefing: the audit-support skill in Anthropic's finance plugin

Anthropic's knowledge-work-plugins repository on GitHub contains a finance plugin, and one of that plugin's skills is audit-support. The skill file, `finance/skills/audit-support/SKILL.md`, opens with this frontmatter:

```yaml
---
name: audit-support
description: Support SOX 404 compliance with control testing methodology, sample selection, and documentation standards. Use when generating testing workpapers, selecting audit samples, classifying control deficiencies, or preparing for internal or external audits.
user-invocable: false
---
```

**The process it describes.** According to the skill, SOX Section 404 requires management to assess how effective the internal controls over financial reporting (ICFR) are. The work has six steps:

1. Scoping identifies significant accounts and relevant assertions.
2. Risk assessment evaluates the risk of material misstatement for each significant account.
3. Control identification documents the controls that address each risk.
4. Testing examines the design and operating effectiveness of key controls.
5. Evaluation determines whether deficiencies exist and how severe they are.
6. Reporting documents the assessment and any material weaknesses.

**The threshold for step one.** An account counts as significant when there is more than a remote likelihood that it could contain a material misstatement, whether individually or in aggregate.

**Its limits.** The skill assists with SOX compliance workflows, but it does not provide audit or legal advice. It says that qualified financial professionals should review all testing workpapers and assessments. It also notes that "significance" and "materiality" are context-specific concepts that auditors ultimately assess. Its stated purpose is to help professionals create and evaluate effective internal controls and documentation for audits.